OpenLens is built for two groups, according to its listing in the Claude plugin marketplace: marketing agencies and brands doing generative engine optimization, abbreviated GEO. The plugin measures how a brand appears in AI-generated answers, and once connected to Claude it lets these users check visibility across platforms including ChatGPT, Perplexity, Gemini, and Claude.